Before letting his crew use an AI workflow on a failed hydraulic press, a maintenance supervisor asks what he will actually get back. If he runs `breakdown-to-next-report`, a skill in Anthropic's Claude for Manufacturing plugin, the output has a defined set of parts. It gives the ranked candidate causes, each with its evidence and a discriminating test that tells it apart from the others, along with the cited history behind each candidate. It states plainly what the sensor data showed. It includes a PM (preventive maintenance) plan adjustment drafted for the planner, and the structured downtime record that flows into the next production report. Two more items come with it: a required figures block, which lists counts with the queries that produced them, and the maintenance section of the Operations command-center page. The diagnosis is advisory, and nothing in the chain writes to a system.